`doc-pin` inside a `doc-code` block of the html-plan plugin (Anthropic's claude-plugins-community repository) says in a clause what a line is. Its `line="N"` uses the number shown in the gutter, `old="N"` targets a removed line, and `tone` is `info`, `warn`, `risk` or `ok`. The skill says a block should hold 10 to 25 lines. On the block, `hl="4-5,9"` highlights lines, `wrap` soft-wraps long ones, `caption` adds a line under the header, and `collapsed` starts it closed.

```html
<doc-code src="server/src/mail/send.ts" lines="20-34" hl="27">
  <doc-pin line="27" tone="warn" title="Throws on a refused address">The worker must catch this.</doc-pin>
</doc-code>
```